**How long is Managed Agents session history kept, and what controls it?**

*I thought a session's history lived in the sandbox and went away with it. Where is it really?*

Session history in Claude Managed Agents (beta) is stored on Anthropic's servers, outside the sandbox by design. It stays there until you delete the session.

Three things limit it: the API keys for the workspace, the Developer and Admin roles in the Claude Console, and session deletion. To manage exposure of that history, review who holds the workspace's API keys and who has the Developer or Admin role, and delete the sessions you no longer want stored.